**Q: I heard that Anthropic's on-call Claude once wrote up a lesson about a mistake its own human teammate made. What did it say?**

It's true, and the engineer in question calls it his favorite entry. Sachin Malhotra, who works on Anthropic's Continuous Integration team, wrote in an August 18, 2026 article that he had made an assumption from a config file before checking the metrics. Claude, working as the team's first responder through Claude Tag, recorded the lesson in lessons.md, its running log of resolved incidents. The entry reads: "query the data first, then theorize. Config tells you what could go wrong; metrics tell you what did."